A harness that changes its tool list between turns, dropping some tools and introducing others, pays for it in caching: on the Claude API, any mid-session addition or removal of tools invalidates the prompt cache. Agents that cannot know their tools in advance need a mechanism that leaves the cached prefix, the earlier part of the prompt, untouched. Appending schemas rather than replacing them achieves that, and appending is how tool search delivers the tools it discovers.